# Timeline of a pull request scan under ci-review

This is the order of work when the Claude Security plugin's ci-review skill, the scan behind the plugin's GitHub Action, reviews a pull request. Its settings come from the probe file `.git/claude-security-probe.json`.

**The scan.** Claude follows the plugin's scan-changes recipe, treating the pull request as a branch's changes. If the probe's `pull_request.merge_base` is a sha, it passes `--base <merge_base>`; otherwise the recipe's default base order applies. A range with no changed files ends the run with a one-line message. No later step begins until the recipe's redactor has finished.

**Patches, if permitted.** Fixes are drafted only when `suggest_patches` is `true` and no finding lists CWE-798, CWE-259, CWE-321 or CWE-671 among its weakness ids in `cwe_id` or `other_cwe_ids`. One such finding means the review shows no finding's text and no fix.

**The re-check.** An entry in the probe's `previous_findings` that has no finding with the same `claudeSecurityPluginFindingId` and `line` in the new `CLAUDE-SECURITY-RESULTS.jsonl` is read again with the Read tool. The verdicts go into `CLAUDE-SECURITY-PREVIOUS.json`: `fixed` when the code was read and the flaw is gone, `not_reassessed` in every other case.

**The completion mark.** If a report was rendered, Claude writes `CLAUDE-SECURITY-COMPLETE`, containing `complete`, into the report directory.

**Explanations.** Unless one of the four CWE ids appeared, each finding that lacks `older_than_the_change` gets its own `claude-security:finding-explainer` agent, dispatched at most eight to a message. None is retried, and a finding with no explanation appears in the review with the scan's own text.

**The closing report.** A few sentences cover what was scanned, how many findings there were, which got a suggested fix when fixes were drafted, and what became of earlier findings.